**Which complexity numbers should my schema linter check?**

*I'm writing a CI check for our Claude structured outputs schemas, targeting `claude-opus-5-6`. I assumed there'd be a table of maximums to encode.*

There is a single explicit one: 256 tools with `strict: true` per request. Strict tools are those whose inputs are held to their JSON Schema. Claude 5.5 and earlier models have some different rules and limits, so don't reuse the check for them unchanged.

The cap exists because the Claude API compiles your JSON schemas, more complex schemas take longer to compile, and the API guards against excessive compilation times. Passing your linter won't guarantee acceptance, though. Internal limits on the size of the compiled schemas also apply, and a request under 256 strict tools can still exceed them.